**Q: Getting a 400 when I approve some tool calls in Claude Managed Agents. My handler confirms every tool event it sees. What's wrong?**

Only events evaluated as `ask` accept a `user.tool_confirmation`, and confirming anything else returns a 400. Filter on `evaluated_permission`, a field carried by every `agent.tool_use` and `agent.mcp_tool_use` event. Its value is `allow`, `ask` or `deny`, so your handler should respond to `ask` and leave the other two alone.

To see why a call got its value, look at the `evaluation` object, which is usually present and names the permission policy that produced the result. Under the `auto` policy, where the server evaluates each call, it also includes a `reason_code` such as `indeterminate` or `high_risk`.